Matching a model to a job follows a simple rule at ABC Legal: high-volume and fast tasks go to Claude Haiku, work where deeper reasoning justifies the cost goes to Claude Opus, and most agents default to Claude Sonnet. Moving an agent between models takes a single changed line. Undoing a change is also trivial, since a new agent version, with optimistic locking, is created on each push. Anthropic's August 2026 customer story lists both as capabilities of Claude Managed Agents that mattered as ABC Legal's fleet scaled.